A tech lead reviewing a pull request notices that five different screens read fields straight from the final result of a Zoom network test. She worries about what happens if those fields differ after the team upgrades the library, and she wants a structure to suggest.

The Zoom plugin in Anthropic's knowledge-work-plugins repository addresses this in the notes to its Comprehensive Network Diagnostic Pattern, an example for the Zoom Probe SDK (`@zoom/probesdk`). The note reads: "Wrap final report fields behind adapter layer for version drift."

The final report is the value that `await prober.startToDiagnose(jsUrl, wasmUrl, config, callback)` resolves to. Version drift means differences that appear from one version to another. An adapter layer is a piece of the team's own code that reads the report's fields and hands them on. With one in place, the five screens read from the adapter, and a change in the report is handled there.